**Do you need the messages in between?**

One question decides how to consume an automated Claude tool loop: does your code use the messages that come before the answer? A progress display that names each tool as Claude calls it does, so it should iterate. A function that simply returns Claude's reply does not, so it can skip to the last message with a call such as PHP's `runUntilDone()`, C#'s `RunUntilDoneAsync()` or Go's `RunToCompletion(ctx)`. Both approaches use the same object, the SDK tool runner, which is in beta.